**Limiting what a helper may touch**

Elena runs the website of a community theater and uses a Claude Code subagent to check pages for outdated show dates. Its system prompt says "never edit files," but she would prefer that it simply didn't have the editing tools.

Two fields in a subagent's YAML frontmatter restrict its tools. The `tools` field names the tools that the subagent gets. The `disallowedTools` field names tools to remove, and the subagent keeps the rest of its available tools. This definition removes Write and Edit:

```yaml
---
name: no-writes
description: Inherits the available tools except file writes
disallowedTools: Write, Edit
---
```

If a tool is listed in both fields, it is removed. Should Elena later add `Edit` to `tools` while it remains in `disallowedTools`, the subagent would not have it. This definition keeps Bash, which can still change files.